**Q: Minimal `main` for an `rmcp` server over stdio?**

The Rust weather server in the Model Context Protocol (MCP) tutorial (revision 2026-07-28) runs over the stdio transport with this function:

```rust
#[tokio::main]
async fn main() -> Result<()> {
    let service = Weather::new().serve(stdio()).await?;
    service.waiting().await?;
    Ok(())
}
```

`Weather` is the server struct that holds the tools and implements `rmcp`'s `ServerHandler` trait, so substitute your own type. The function constructs it, passes `stdio()` to `serve`, and then awaits `service.waiting()` before returning `Ok(())`. The `#[tokio::main]` attribute is what lets `main` be async. A stdio-based MCP server must never write log output to stdout, because that corrupts the JSON-RPC messages and breaks the server.